**Q: Can I get Claude Code to troubleshoot its own configuration problem so I don't have to work through logs alone?**

A: Yes, with the `/debug [issue]` command, where `[issue]` is the place to describe the problem. The command does two things. It enables debug logging for the session, and it prompts Claude to diagnose the problem using the log output and the settings paths. For example:

```
/debug my project setting isn't taking effect
```

It complements the inspection commands. `/context`, `/status`, `/hooks` and `/mcp` show you what loaded and what is active, while `/debug` has Claude carry out a diagnosis from the log output.